**AI Fluency for Scientists (beta)**

"AI Fluency for Scientists (beta)" is a structured Claude Academy course that teaches how to approach work in an AI-fluent way. It contains 40 lessons and takes about 3 hours in total. A single lesson runs 2 to 7 minutes, and most lessons are hands-on exercises done in Claude. Finishing the course does not earn a completion badge.